**Do I have to go through Anthropic's own platform to use Claude models, or is there a route through Amazon? A coworker told me Claude is only available directly from Anthropic.**

Your coworker is mistaken on that point. Claude, Anthropic's family of models, can be run through Amazon Bedrock, so going directly to Anthropic is not the only way to use it. This option goes by the name Claude in Amazon Bedrock, which is the term to look for when you research it.

The Claude Help Center has an Amazon Bedrock collection with six articles. Among the topics covered are what Amazon Bedrock is, how to get access to Claude there, whom to contact for customer support, where to find the documentation, and which AWS Regions offer Claude models.